The ToolUniverse extension for the Claude Desktop App supports target-to-candidate workflows in drug discovery. The workflow queries disease-target associations using the OpenTargets API, retrieves protein structures from RCSB PDB, analyzes molecular interactions with ChEMBL compound data, predicts binding affinities using integrated ML models and generates research hypotheses for therapeutic development. A sample prompt for Claude reads:

```
Identify targets for hypercholesterolemia, prioritize one using evidence from OpenTargets and literature, then screen known drugs and close analogs, and rank candidates by predicted binding and ADMET tradeoffs. Provide intermediate evidence and a final shortlist.
```